# Sign in with Claude for plugins: what it is and why Anthropic built it

A plugin connects Claude to an outside app or tool. Claude can suggest a relevant plugin in the middle of a chat, at the moment a user needs one. A person who wants to cite sources, for instance, might be pointed to a research database. The difficulty is that someone new to the product often needs an account before the plugin can be used.

On December 16, 2026, Anthropic announced a beta feature called Sign in with Claude to address this step. It has two sides. Users can sign up for, or sign in to, supported plugins with the Claude account they already have, and a first-time user can create the required account that way. Developers can offer Claude as one of the sign-in options for their plugin.

Anthropic's reasoning centers on where people give up. In its announcement, the company wrote that when a user is new to a product, "the sign up step can often be where potential new users fall off." To simplify that step, a developer adds the Claude option from the plugin's MCP server.

One benefit Anthropic claims for developers follows from this reasoning: acquiring new users. According to the company, the option reduces drop-offs at sign-up because it makes trying a product for the first time easier for Claude users. A suggestion in chat brings a user to the plugin, and the Claude account gives that user a way to create the account the plugin requires.